An x86_64 machine running Ubuntu 22+, CentOS 8/9 or Oracle Linux 8, equipped with gcc/g++ that supports C++11 and with cmake 3.16+, matches what is needed to build a headless Zoom meeting bot. These operating system, architecture, compiler and build tool requirements are the ones that the Zoom plugin's `meeting-sdk/linux` skill, in the anthropics/knowledge-work-plugins repository, states for the Zoom Meeting SDK for Linux.